**Naming an MCP server and its tools**

Anthropic's anthropics/skills repository on GitHub contains a skill called mcp-builder, and among its reference files is a guide titled "MCP Server Best Practices". The guide treats naming at two levels: the name of the Model Context Protocol (MCP) server itself, and the names of the tools that the server offers.

The pattern for a server name depends on the language the server is written in. A Python server is named `{service}_mcp`, in lowercase with underscores, which gives `slack_mcp`, `github_mcp` and `jira_mcp`. A Node or TypeScript server is named `{service}-mcp-server`, in lowercase with hyphens, which gives `slack-mcp-server`, `github-mcp-server` and `jira-mcp-server`. In either language the guide asks for four qualities. The name should be general, it should describe the service being integrated, it should be easy to infer from the task description, and it should carry no version number.

Tool names follow a separate convention. They are written in snake_case, meaning lowercase words joined by underscores, in the format `{service}_{action}_{resource}`. The guide prefers `slack_send_message` to a bare `send_message`, and `github_create_issue` to a bare `create_issue`. Its reason for the service prefix is that a developer should anticipate the server being used alongside other MCP servers.

Two further rules shape the wording. Tool names should be action-oriented and start with verbs such as get, list, search or create; `search_users`, `create_project` and `get_channel_info` are the guide's illustrations of snake_case names. They should also be specific, since a generic name could conflict with a tool from another server.